"I picked Fable 5.1 weeks ago, so why does my saved choice look different now?" A data analyst on a Pro plan asked this after updating Claude Code, while his colleague on a Team plan saw no change at all. Both experiences trace back to Claude Code 2.1.321 (November 9, 2026). That release moved saved Fable 5.1 model picks to `fable`, and it also made Claude Fable 5.2 the default Fable model. The timing depended on the plan. On Pro and Max plans the move happened at once. On Team and Enterprise plans it waited until the organization allowed it, which explains the colleague's unchanged setting. Anyone who prefers the earlier model can switch back to Fable 5.1 from inside a Claude Code session with this command:

```
/model claude-fable-5-1
```